**How to fix a PR Review Toolkit request that goes wrong**

The PR Review Toolkit (`pr-review-toolkit`), a plugin in Anthropic's `claude-plugins-official` repository, has six review agents that are triggered by requests matching their focus areas. Its README describes two failures and how to correct each.

*When no agent runs after a review request:*

1. Make the request more specific.
2. Mention the agent type explicitly, such as pr-test-analyzer.
3. Reference the specific concern, for example "test coverage".

*When an agent reviews too much or looks at the wrong files:*

1. Specify which files it should focus on.
2. Reference the pull request (PR) number or the branch.
3. Mention "recent changes" or "git diff".

Both remedies agree with the README's general tips, which advise targeting specific agents for a focused review and keeping attention on changed code rather than the entire codebase, since over-use is something it warns against. The same tips say to run the agents before creating a PR, not after.

Once the right agent has run on the right files, its report should follow the format the README describes for all six agents: each issue is clearly identified, tied to specific files and lines, explained as to why it is a problem, paired with suggestions for improvement and prioritized by severity. Deal with the critical issues first, then run the agent again to verify the fixes.